**Retry or stop? Reading bare statuses on unlink**

Noor's dog-training advice app calls a string method on the `error` field after a failed unlink, and one day it crashes because the field holds an object.

Some refusals from the revocation endpoint of Claude Platform OAuth (a Beta Service) carry only a status. Their body might not be JSON, and when it is JSON, `error` is an object instead of a string. Noor's code should then act on the status:

| Status | Meaning | Action |
| --- | --- | --- |
| `400` | A parameter is longer than its limit | Correct the request and don't retry |
| `429` | Too many failed requests from her IP address | Retry with backoff |
| `500` | Processing failed | Retry with backoff, and contact support if it keeps happening |
| `501` | Anthropic turned the endpoint off | Don't retry, and contact support |
| `503` | The request didn't finish | Retry with backoff, same parameters, new client assertion |